`client.beta.skills` stops sending the `skills-2025-10-02` header, and returns the same shapes as `client.skills`, starting with these Claude SDK releases. Both namespaces reach the Skills API, which manages Agent Skills.

| SDK | First release without the header |
| --- | --- |
| Python | 1.2.0 |
| TypeScript | 0.122.0 |
| Go | 1.68.0 |
| Java | 2.59.0 |
| PHP | 0.45.0 |
| Ruby | 1.67.0 |
| C# | 12.44.0 |